Sequence design is step 2 of binder-gauntlet in Anthropic's `life-sciences` repository, a light GPU step. It runs ProteinMPNN or SolubleMPNN, both from the LigandMPNN code base, over the whole `backbones/<batch>/` folder, with the target chain fixed and a few sequences per backbone. It writes `sequences/<batch>.fasta` and a table mapping sequence id to backbone. A batch typically takes seconds to a few minutes, cheap enough to share a run with backbone generation (step 1).